**Q: Batching olympiad problems in one Workflow: how do results get matched back to problems? By order?**

By label, not by order. When several problems are batched in one Workflow, the math-olympiad skill in Anthropic's anthropics/claude-plugins-official repository tells Claude to set `opts.label` on every `agent()` call so that it includes the problem ID. The skill's example is:

```
label: "P3:solver:2"
```

Here `P3` is the problem ID. The skill warns that without labels, 36 results come back with no problem association. It has the problems run in parallel and states that "the label is what matters, not ordering."